**Fixed labels on Claude apps gateway telemetry**

The Claude apps gateway relays OpenTelemetry (OTLP) data from developers' Claude Code sessions to the collectors listed under `telemetry.forward_to` in `gateway.yaml`. An administrator can attach fixed labels to that data with `telemetry.resource_attributes`. Each label is an OpenTelemetry resource attribute, a key and value that describes where the telemetry came from. The labels apply to sessions signed in through the gateway, and every destination receives the same set.

```yaml
telemetry:
  forward_to:
    - url: https://otel-collector.internal.example.com
  resource_attributes:
    service.namespace: claude
    deployment.environment.name: prod
```

Two other keys must be set before sessions get the labels: `telemetry.forward_to`, shown above, and `listen.public_url`. The key also has a version requirement on the server side, since every gateway replica needs Claude Code v2.1.281 or later.

Some observability backends don't index resource attributes, which would make the labels unusable as filters. Claude Code therefore copies each label onto every metric data point as well, so a query such as "token usage where `deployment.environment.name` is `prod`" works in those backends. Claude Code's metrics cardinality control can turn the copy off.

One setting displaces the labels. The gateway delivers them to clients by pushing the environment variable `OTEL_RESOURCE_ATTRIBUTES`. If a managed policy, which is a set of managed settings the gateway applies by identity provider group, sets `OTEL_RESOURCE_ATTRIBUTES` in its own `env` block, terminal sessions matched by that policy get the policy's value instead of the labels from `telemetry.resource_attributes`.